Anjali, a machine learning engineer at an agricultural analytics firm, runs `/login` in Claude Code and lands on her identity provider's error page. She can't send a single prompt. Her company uses **Vertex AI** with **Workforce Identity** on the Enterprise Admin Console's **Connection** page.

That setup is in-app Workforce Identity sign-in, which Claude Code uses from version 2.1.345. If the sign-in flow isn't `broker`, the admin must register the terminal's redirect URI before developers use 2.1.345 or later. Until the URI exists, `/login` ends on the identity provider's error page, so developers who are signed in to the organization can't send prompts.

The fix belongs to the admin. They add the URI ending in `/gateway-sign-in/callback` to the application registered for the same sign-in in Claude Desktop, and keep the Claude Desktop URI beside it.